**None of the partner drivers suit our setup**

*We evaluated the provider drivers for Claude's browser toolset and they don't fit how we run browsers. What are our options?*

You can implement a driver yourself. A driver is the code that operates the browser for the browser toolset in Anthropic's Python and TypeScript SDKs (beta), and you can write one with a browser automation library such as Playwright. This is an advanced case, intended for your situation, where no provider's driver fits.

For something to study, look in the `browser-toolset` folder of the anthropics/claude-quickstarts repository on GitHub. It holds an example browser driver in Python and TypeScript that controls Chromium through the Chrome DevTools Protocol (CDP). Treat it as a reference only, because it isn't production code.